A lead developer at a small game studio, Tomás, copied a few lines from an example configuration into his project's Claude Code settings. Some of the restrictions he added seem to do nothing, and he wonders whether he put them in the wrong place.

That may be exactly the cause. The example settings files in the `examples/settings` folder of the anthropics/claude-code repository may be applied at any level of Claude Code's settings hierarchy, but certain properties only take effect if they are specified in enterprise settings. The folder's README gives three examples of such properties:

- `strictKnownMarketplaces`
- `allowManagedHooksOnly`
- `allowManagedPermissionRulesOnly`

If Tomás placed any of these at another level, they will not take effect there, and they need to go in enterprise settings. The three names are examples, so other properties may carry the same condition.